**Escape codes cluttering workshop output**

Strings like `\033[96m` scattered through the output of anthropics/agent-sdk-workshop are ANSI color codes printed as literal text. Two situations cause this in the Python workshop for the Claude Agent SDK: piping the output to a file, and using a terminal with no ANSI color support. Either case is solved by setting a variable ahead of the command, as in `NO_COLOR=1 ./workshop demo`.